**`billing_policy`: two ways to get it rejected**

`billing_policy` is where a Claude API request sets `bill_to` in Claude Platform linked billing (beta). Two errors in using it come back as `400 invalid_request_error` with no error code:

- It is sent without the `user-profiles-billing-2026-10-01` beta header. Add the header.
- One of its fields is missing or invalid. Correct `billing_policy`.

Only requests that send `billing_policy` need that beta header.